# Which system prompt did that Claude request carry?

After an odd answer from the Claude Messages API, a common first question is what the model was actually told. An OpenTelemetry trace answers it if the content mode was Full content, the mode that puts prompts and responses in spans. Open the request's server span, the one that the API emits under the name `anthropic.messages.create`. Read the system prompt from `gen_ai.system_instructions`. Then compare the request's messages, stored in `gen_ai.input.messages`, with the response, stored in `gen_ai.output.messages`.